Eleven tools become available to Claude through one persistent memory integration on the Claude marketplace. In their listed order they are:

```
add_memory
search_memories
get_memories
get_memory
update_memory
delete_memory
delete_all_memories
list_entities
delete_entities
list_events
get_event_status
```

The integration that provides this set is Mem0, which lets Claude store, search, update or forget memories such as user preferences, project context and conversation history across sessions.